When a vulnerability in Model Context Protocol (MCP) software is being actively exploited, or a severe incident is in progress, say so at the very start of the report. The route for such an emergency is the same one used for ordinary vulnerability reports, filed on the repository that is affected and kept out of public issues, discussions and pull requests: a private advisory.